**Output tokens went up after a prompt change**

If output token counts for a Claude Opus 5.6 coding agent climb by around a tenth after a system prompt revision, check whether the revision asked for a plan and running commentary. Anthropic measured about 10 percent more output tokens with such text. In exchange, the model dependably described its plan before acting, which it may skip when unprompted by going straight to tool calls. The pattern is known as asking for progress updates.